**Two sets of reasoning in one history**

After a refusal and a successful retry, a Claude conversation can hold thinking from two authors: the model that was asked first and the fallback model that took over. The fallback model answered without the thinking of the model that declined, since no permitted fallback model can read it. The model able to read both sets is the originally requested one, once the conversation returns to it. Some model pairs are excluded because they work only on the cloud platforms listed under Preserved thinking, so the result depends on the pair and the platform.